Every night, Ingrid's job at a logistics company adds new dispatchers to Zoom and schedules their orientation calls. The job stalls because nobody is awake to click a link in an inbox.

For automated provisioning, the Zoom plugin's "User and Meeting Creation Chain" guide recommends the `autoCreate` action, because it avoids waiting for email activation. The action is a value sent with `POST /users`. The `create` action sends an activation email that the user must click, while `autoCreate` creates a pre-activated user with immediate activation. The guide marks it as best for automated systems.

Its chained example uses the helper `createUserAutoActivate` for this:

```javascript
const user = await createUserAutoActivate({
  email: userInfo.email,
  firstName: userInfo.firstName,
  lastName: userInfo.lastName,
  type: 2  // Licensed user
}, accessToken);
```

The example still checks that `user.status` is `'active'` before it creates the meeting.